It is late, and an operations engineer called Sam needs to relabel one encryption key record. Writing a program for a single change seems excessive, so he reaches for his terminal.

The Claude API's Update External Key endpoint can be called with plain curl. He sets `EXTERNAL_KEY_ID` to the ID of the external key config and `ANTHROPIC_API_KEY` to his key, and starts from this command:

```bash
curl https://api.anthropic.com/v1/organizations/external_keys/$EXTERNAL_KEY_ID \
    -H 'Content-Type: application/json' \
    -H 'anthropic-version: 2026-10-21' \
    -H "Authorization: Bearer $ANTHROPIC_API_KEY" \
    -d '{}'
```

The fields to change go inside the JSON body. Sam replaces `{}` with `{"display_name": "prod-us-key"}`, and because the update is partial, the omitted fields are untouched. He keeps in mind that `geo` and `provider_config` cannot be changed once any workspace references the config.